**We run a dozen AWS accounts across four regions each. Am I really clicking through the Bedrock console 48 times to ask for zero data retention?**

No. Access to zero data retention (ZDR) for end customers on Amazon Bedrock is requested once for each AWS account, not in every region, so the number of regions doesn't multiply the work.

With that many accounts, use the AWS CLI instead of the Amazon Bedrock console. The CLI is also the right route when the console doesn't let you request access, or when the admin who accepts the terms is someone else, since it gives you a link to send them. Whichever route you take, make each request when the admin is ready.